To decide for yourself which model handles a custom subagent's work in Claude Code, you have three kinds of value to choose from: an alias (`sonnet`, `opus`, `haiku` or `fable`), a full model ID like `claude-opus-5-5`, or the word `inherit`. Whichever you pick goes in the `model` field of the subagent file's YAML frontmatter. Setting it isn't required. A definition without the field leaves the choice to Claude Code, which follows its subagent model order to settle on a model.